**The `SDKSession` interface**

`SDKSession` is the type of a session in the V2 session API of the TypeScript Agent SDK, available through 0.2.x and removed in 0.3.142. It has four members: a read-only `sessionId` string, `send()` for dispatching a message, `stream()` for reading the response, and `close()` for ending the session.

```typescript
interface SDKSession {
  readonly sessionId: string;
  send(message: string | SDKUserMessage): Promise<void>;
  stream(): AsyncGenerator<SDKMessage, void>;
  close(): void;
}
```

Both `unstable_v2_createSession()` and `unstable_v2_resumeSession()` return a value of this type.